Six Opus versions can follow a summary with verbatim recent turns on the Claude API, Amazon Bedrock (bedrock-runtime), Claude Platform on AWS, Google Cloud (Google managed) and Microsoft Foundry (hosted on Anthropic): Claude Opus 5.6, 5.5, 5, 4.8, 4.7 and 4.6. The count falls to four on plain Amazon Bedrock, which lacks Opus 5.6 and Opus 4.6. It falls to three on Microsoft Foundry (hosted on Azure), where Opus 4.7 is missing too. The feature being counted is keep-tail compaction, a Messages API beta.